**We want Enterprise Frontier Safeguards on our AWS account. Start at Linked accounts in the portal as usual?**

Not in this case. Platforms that send user profile IDs to Amazon Bedrock normally begin linking an AWS account in Anthropic's Verification Portal. When you want Enterprise Frontier Safeguards for that account, the link must always begin on the AWS side. The same rule holds if you want zero data retention (ZDR) for an AWS account. Your Anthropic account team can tell you how to start from AWS, so ask them for the procedure. Do that before touching the portal flow, because a linked account isn't something you can unlink yourself.